**I'm new to the Claude organization analytics API. I don't want a count of users or sessions, only how many times a plugin was used on a particular day. Which field has that?**

Read `invocation_count` on the plugin's row in the Get Plugin Usage response (`GET /v1/organizations/analytics/plugins`). It is a number giving the plugin invocations on the requested day, which you choose with the `date` query parameter as a UTC date in YYYY-MM-DD format. The neighboring fields measure other things: `install_count` counts distinct users who installed the plugin, and `distinct_user_count` counts distinct users who installed or invoked it.